**Comparison: early legal AI, general-purpose tools, and GC AI**

Anthropic's case study on GC AI, a Claude-powered platform for in-house legal teams, measures the product against two different baselines. One is historical and rests on the CEO's account. The other is a survey result.

| Baseline | Who makes the claim | What is claimed |
|---|---|---|
| Legal AI systems before stronger models | Cecilia Ziniti, Co-founder and CEO of GC AI | They needed more manual prompting and editing, and outputs often required significant cleanup. |
| General-purpose AI tools without legal workflow structuring | Survey of more than 100 active GC AI customers | GC AI showed 21% greater accuracy on legal tasks. |

Ziniti's criticism of the earlier systems had two parts. Cleanup limited their practical value for busy legal teams, and lawyers still had to verify sources. With both burdens combined, she said, early AI models alone didn't save time or yield better results for most lawyers.

GC AI treats verifiability as a central design principle, and two features serve it. Exact Quote ties a conclusion directly to the text it came from, which lets a lawyer trace every finding to its origin. Integrated search brings up primary and secondary legal materials and produces complete citations that connect the analysis to specific statutes, regulations, and official guidance.

The survey that produced the accuracy figure also found a 14% reduction in outside counsel spend, which the case study links to teams handling more work internally. The 21% figure carries its own condition: the comparison is with general-purpose AI tools that lack legal workflow structuring.